**Q: Infobip Message for Claude: which tools does it expose? One per channel?**

There isn't a tool per channel. Infobip Message, as listed in the Claude Marketplace, provides two tools: `check_status` and `send`. The four channels it supports are SMS, RCS, MMS, and Viber, and neither tool is named after any of them. This fits the listing's description, which says an AI agent can send messages across those channels through a single tool call. The same description mentions the possibility of getting delivery reports back so that the agent knows whether a message landed. The full tool list on the Infobip Message listing is `check_status` and `send`.